**Does `ant beta:worker` run on Amazon Bedrock?**

No. The `ant beta:worker` command of `ant`, the Claude Platform CLI, is not supported on Amazon Bedrock. Moving to another cloud option doesn't help, because the command is also unsupported on Google Cloud, Claude Platform on AWS and Claude in Microsoft Foundry.

Other parts of the CLI do work once you select Bedrock with `ANTHROPIC_BEDROCK_REGION` or `--bedrock-region`. You can send messages with `ant messages create`, list agents with `ant beta:bedrock:agents list`, attach to a session with `ant beta:bedrock:sessions connect`, and manage agents and memory stores with `ant apply`.